Maribel runs operations at a regional logistics firm, and her chief executive has asked her to try AI somewhere in the business before committing further. She wants to know what a good first attempt should achieve. Anthropic's Enterprise AI Transformation Guide addresses this in Chapter 03, "Step 2: Launch a pilot". It says that successful pilots do two things together: they deliver quick wins, and they build organizational capability.

The chapter gives three instructions for getting there. The first is to choose projects carefully, the second is to showcase cross-functional potential, and the third is to learn rigorously from every experiment. Maribel can therefore judge her plan by whether it will produce an early result and leave the company more capable, and she can organize her work around selection, sharing across departments and review.